A junior developer named Tomás is writing a small helper function that looks up one strand of an agent's work. He has saved only the identifier of that strand and is wondering whether it is enough, or whether the lookup needs something more.

He is calling Get Session Thread, a beta Claude API endpoint for Managed Agents, and it takes two path parameters: `session_id` and `thread_id`. Both are strings, and both sit in the URL itself:

```
GET /v1/sessions/{session_id}/threads/{thread_id}
```

So the thread ID alone does not complete the address. A thread is an execution thread within a session, and the path names the session first and the thread second. Tomás changes his helper to accept two string arguments and stores the session ID alongside every thread ID that he records.